Speed is the reason a subtitle-cleanup tool is being rewritten from Python into Rust. The old Boto3 script has the string `bedrock-2023-05-31` in its JSON, and the developer can't tell where that string belongs in the new code, or whether it is still needed.

That string is the API version for Claude on Amazon Bedrock's `bedrock-runtime` endpoint, and its location depends on the client. Boto3, the AWS SDK for Python, carries it as a body field:

```python
body = json.dumps(
    {
        "max_tokens": 256,
        "messages": [{"role": "user", "content": "Hello, world"}],
        "anthropic_version": "bedrock-2023-05-31",
    }
)
```

The Anthropic Rust SDK sets it once on the client builder, as a default header:

```rust
let client = bedrock::ClientBuilder::from_env()
    .region("us-west-2")
    .default_header("anthropic-version", "bedrock-2023-05-31")
    .build()?;
```

The spellings differ: an underscore in the body field, a hyphen in the header. In Rust the header is required for models numbered 4.6 or lower, such as `global.anthropic.claude-opus-4-6-v1`, which don't support API version `2026-10-21` on Bedrock.